Helping registered investment advisors, or RIAs, make use of innovation inside the tools they already work with is the purpose one firm attached to its collaboration with Anthropic. It said this makes serving clients and scaling a practice easier for those advisors. The firm that gave this explanation, in a quotation on the page presenting Claude for Financial Advisors, is Schwab.